**Lead Agent in the Multi-Agent Research System demo**

The Lead Agent is the coordinator of the Multi-Agent Research System, the Python `research-agent` demo in `anthropics/claude-agent-sdk-demos`. Its tool is `Task`, which it uses to spawn subagents, the helper agents that carry out delegated work. Its purpose is to coordinate the research and delegate. Web searches belong to the Researcher subagents, charts to the Data Analyst, and the PDF report to the Report Writer.